**Which Fountain products run on Claude?**

Anthropic's case study lists three key capabilities through which Claude powers the AI-native platform of Fountain, a frontline workforce management company: Fountain Copilot, AI Recruiter and Agent Studio. Fountain Copilot is the orchestration agent, through which users run frontline operations in natural language. AI Recruiter is the tool that applicants can speak with in place of a human. Agent Studio is where Fountain's customers build and test their own bespoke agents using any Claude model.